Ravi's team at an education-software company started with a handful of automated checks on their coding agent and now has forty. One failure blocks the merge, and he wonders whether the bar has to be a perfect score.

These are Claude Code evals, task prompts with checks that define an acceptable result. In the example workflow from Claude Academy's AI-native SDLC playbook, the threshold is indeed every eval passing. The shell loop counts failures in a variable called `failed`, and the job ends like this:

```bash
echo "$failed eval(s) failed"
[ "$failed" -eq 0 ]
```

The last line succeeds only when no eval failed. That strictness belongs to the example, though, and a suite of 20 to 50 evals may set a lower threshold. Ravi's forty fall in that range, so his team can choose a lower pass rate and enforce that one as the merge check.